Every Monday, the developer at a small tea importer runs a script that pulls stock counts, then works out by hand which blends will run short. She wants an assistant that fetches a record, considers what it means and decides what to fetch next.

Anthropic's tutorial "Build an agent that thinks across tool calls" builds a close match on Claude Platform. Its small inventory agent answers questions about a shop's stock through a single tool, `get_record`, which returns a product or supplier record by ID. The agent reasons between tool calls and keeps that reasoning from one turn to the next. The tutorial also shows where thinking appears in a tool loop, what to send back and what it costs.

She needs two things to start: the SDK for her language and a credential for the Claude API. The tutorial's records are made up, and its printed outputs are illustrations.